**Allocation Review step of the client-review skill**

Allocation Review is Step 3 of the `client-review` skill in the meeting-prep-agent plugin of Anthropic's anthropics/financial-services repository. It compares a client's current allocation with the target allocation in a table whose columns are Asset Class, Target, Current, Drift and Action. Drift is the gap between current and target. The rows cover seven asset classes: US Large Cap, US Mid/Small, International Developed, Emerging Markets, Fixed Income, Alternatives and Cash.